**What tends to bite people who turn on `EagerInputStreaming`?**

*About to enable it for a search tool on the Go streaming tool runner. My schema is tight, so I was planning to drop the argument checks from the handler. Any gotchas?*

Dropping those checks is the gotcha. In the Claude API Go SDK, the beta streaming tool runner (`client.Beta.Messages.NewToolRunnerStreaming`) performs no validation of a tool's input against its `InputSchema()`. However tight the schema is, the handler can't assume that what it receives conforms to it. Checking the input is the handler's job, so keep that code in your search tool and run it before using the arguments.

For the setup itself, add a `BetaToolParam` to `params.Tools` with the `EagerInputStreaming` field and the tool's `Name()`, `Description()` and `InputSchema()`, in addition to passing the tool to the runner.